**Checklist for a `400` from the Plugins API**

`400` from the Claude Enterprise Plugins API can have these causes on any request:

* The input is invalid.
* The operation does not apply to this plugin or marketplace.
* The endpoint does not recognize a query parameter.

Requests that omit the `ce-plugins-2026-09-01` beta have four more: a missing or invalid `anthropic-version` header, a beta that the API does not recognize, a beta that the organization has no access to, and two betas that conflict.